A landscaping firm is moving its garden-design agent to new hardware. The developer's checklist has a single line, "copy the database," even though clients upload site photos and the agent relies on stored credentials.

A self-hosted Claude Managed Agents server can keep two kinds of data outside its database, so the checklist may need more lines:

- **File contents.** With the Files API turned on, each file's contents sit in your file store, a bucket or a directory. The database holds just the file's name, size, and owner.
- **Vault credential secrets.** If you configure a secret manager, the secret of each new vault credential (an `mcp_oauth` credential, for example) goes there instead of into the database.

Secrets stored before the secret manager was configured aren't moved. They remain in the database, so the firm's secrets may be split between both places.